A recruiter is about to talk terms with a candidate in Brazil. She asks the legal team to have Claude look up the notice period and mandatory benefits while it builds the hiring plan.

The international-expansion skill in the employment-legal plugin of Anthropic's claude-for-legal repository says it does not do that. It does not advise on specific local employment law, which it calls outside counsel's job, and it does not state country-specific rules from its own knowledge. Its reason is that the substantive rules change frequently and vary by role, headcount and industry.

Every country is instead routed through an outside-counsel briefing, a structured request that the skill drafts from the intake answers. The recruiter's questions fall under its termination and mandatory benefits topics. Every substantive local-law answer comes from that briefing, so she gets hers from outside counsel.